A QA team runs an agent that clicks through web checkout flows on a 4K monitor. Large screenshots pasted into ordinary messages are accepted, yet the same captures returned to the agent mid-run produce a validation error.

The Claude API treats the two cases differently. An ordinary oversized image is downscaled before processing. Screenshots and zoom images returned in a `tool_result` to the computer use and browser use toolsets are not: the API rejects one that exceeds the model's limits. The application must resize these before returning them. The limits are a 2,576 px long edge and 4,784 visual tokens (28×28-pixel patches) on Claude 4.7 and later models, and 1,568 px and 1,568 visual tokens on all other models.

If the team wants that strictness for other images too, it can set the image block's `transformations` field, which gets an oversized image rejected with an error instead of downscaled.